Arctic Frost is one of the themes in the theme-factory skill, which is part of Anthropic's anthropics/skills repository on GitHub. Skills are folders of instructions, scripts, and resources that Claude loads dynamically for specialized tasks. The theme is defined in the file `skills/theme-factory/themes/arctic-frost.md`, which describes it as "A cool and crisp winter-inspired theme that conveys clarity, precision, and professionalism." That file also sets out the theme's color palette, its typography and the kinds of content it suits best.